# Review comments: SIEM rules for Inference hooks events

A security engineer drafted four monitoring rules over the Activity Feed of a Claude Enterprise organization. They track Inference hooks, which pass content to the company's AI security server for an allow or deny verdict. The feed covers configuration changes, denials, circuit breaker trips, and requests that proceeded uninspected because no verdict could be obtained.

**Rule 1: "Page when `inference_hooks_circuit_breaker_tripped` appears ten times."**
Change the threshold to one. The activity is written once per trip, not once per affected request. Also confirm that the Compliance API is enabled for the organization, since the trip isn't recorded otherwise. Administrators are separately notified in the claude.ai notification center.

**Rule 2: "Count failed checks by reason."**
This works only while **Enforce verdicts** is on and **Mode** is **Allow the request**. In that state, expect `endpoint_timeout`, `endpoint_error` for other problems calling our server, and `internal_error` for failures on Anthropic's side. If someone selects **Block the request** or **Shadow mode**, individual failures stop being recorded and the chart falls silent, so label it with that condition.

**Rule 3: "Match denials to our server logs by timestamp."**
Join on identifiers instead. Denial records include identifiers meant for linking each denial to the corresponding record in our own system.

**Rule 4: "List refused uploads with their file names."**
The feed can't supply this. File checks (beta) add records for denied files and for files let through without a verdict, but such a record only marks that a file was concerned and contains no other file data. Files refused for size, and files refused with no verdict, produce nothing. The same is true of a file that proceeds because Anthropic can't read whether the organization may use Inference hooks.